**Q: We keep a baseline latency figure in our wiki. Can I benchmark just the new config and diff against that?**

A stored figure isn't a valid baseline. Claude API latency varies with traffic load and time of day, so a gap between the wiki number and today's timing may have nothing to do with your change.

Compare within one run: time the current setup beside the new config, on the same tasks, from the same client. The claude-api skill's `/claude-api latency-optimize` workflow holds this as a ground rule and never compares against an earlier number. If the side-by-side difference turns out to be inside the measurement noise, the result to report is "can't tell".